**Project file metadata never has Purview labels**

*Chat uploads give me sensitivity labels through the Compliance API's Get file metadata call, but for files in a Claude project the field is null or missing every time. Where else can I look?*

Try the Activity Feed. For project files, `purview_sensitivity_labels` (the field holding Microsoft Purview sensitivity labels) is absent or `null` in both file metadata and chat messages, without exception. That doesn't tell you the file is unlabeled.

The feed's upload activities can carry the field, including `claude_project_file_uploaded` and `claude_project_document_uploaded`. The feed might show the label, but it won't always: Word and PowerPoint files in a project on claude.ai reach Claude as text only and have no labels there either. This is a beta feature for Claude Enterprise organizations.